An agent that catalogs donated books for a public library sometimes works for long stretches without producing visible output. The developer following it worried that a quiet connection would be dropped, so he added code that closes and reopens the connection after every short lull.

Claude Managed Agents already plans for quiet periods. The streaming endpoint, `GET /v1/sessions/{id}/events/stream`, uses Server-Sent Events (SSE) to deliver session events in real time. It is long-lived by design, and the server sends periodic heartbeats to keep the connection alive. A connection that stays open is working as intended.

Heartbeats have one side effect on raw HTTP clients in Python: each arriving byte resets the per-chunk read timeout in `requests` or `httpx`, so those timeouts do not cap total time. The SDK's `client.beta.sessions.events.stream()` handles timeout and retry sanely and is the preferred way to read the stream.